"What will they be able to see?" is the only comment on a change request filed by a developer at a surfboard manufacturer. The request asks to connect the Azure subscription that hosts an internal design-notes assistant to the company's Anthropic organization, and the developer had guessed that Anthropic would see little more than the subscription's name.

The guess is too narrow. Linking an Azure subscription in Anthropic's Verification Portal includes a verification setup, run in the cloud, that gives Anthropic the Reader role on the subscription. Reader can view the subscription's resources and settings, and it can also view some data, such as logs. An accurate reply to the reviewer names all three.

The access can be removed at any time, following **How to revoke** on the account's page in the portal. The subscription stays linked after that, and unlinking goes through the account team or Anthropic support.